**Can an enum be too long?**

*Claude API tool schema, `timezone` parameter, huge list of allowed values. Some calls come back with a value that isn't listed.*

Yes. An enum, the fixed list of values a parameter may take, can be large enough that Claude sends values outside it. There are two fixes. One is to shrink the enum, for instance by keeping only the time zones your application really handles. The other is to add `input_examples` to the tool definition so that Claude sees valid choices in use.

Size isn't the only suspect: missing strict mode is the other likely cause of out-of-enum values. You can add `strict: true` to the tool only if its schema is within strict mode's supported subset.